**Our Claude API error handling digs through the response body to work out what went wrong, which feels brittle. Is there a cleaner approach in the SDK?**

There is. Error codes were added to the Claude API SDK on November 4, 2026, so that you can handle one specific cause of an error without parsing the response body.

Every API error now carries three things: the API's error code, its message, and its details. Each error code also has an exception class of its own, so you can catch just the cause you care about. Go is the exception: there, each error code is a constant. To get error codes, update to the latest version of the SDK.